**Q: My environment can't produce zoomed captures. I figured zoom was opt-in, so can I just ignore it or return an error?**

It isn't opt-in. Every member tool of Claude's computer use toolset, `computer_toolset_20260801`, is enabled by default, and that includes `zoom`. When your environment can't generate zoom images, withhold the member instead of leaving it on and answering with errors. The toolset entry's `configs` parameter holds per-member settings keyed by member name:

```json
{
  "type": "computer_toolset_20260801",
  "configs": { "zoom": { "enabled": false } }
}
```

Members you leave out of `configs` keep their defaults. Your handler still needs a fallback: if Claude calls a member that you withheld or never implemented, answer that block with a `tool_result` that has `is_error: true`.